**Invoice fields as JSON that matches a schema**

An accounting script passes invoice text to Claude and needs JSON whose shape matches a schema. Starting the reply by hand with a final `assistant` message, known as a prefill, isn't the route for this. The script finishes `messages` with its `user` message and uses structured outputs, configured through `output_config.format` in the Messages API, so that the response follows the schema. It must pick one mechanism even on Claude 4.5 and earlier models, where prefills are accepted: combining the two yields a 400 error.